A call-center director sits on the approval committee but does not read code. She needs to see when the steps her agents perform each day will move to the new system. The Modernization Brief from the code-modernization plugin's modernize-brief command has a part for non-technical approvers like her, called Business Walkthroughs.

For each persona flow listed under `flows` in `topology.json`, Claude writes a short table showing the persona, what happens in business language, which legacy modules implement it, and which phase replaces each module.

If `topology.json` has no flows, Claude derives 2–3 from the system's entry points. It marks those as needing confirmation from a subject-matter expert (SME).